# State table for a client that supports the advisor tool

An agent loop on the Claude Messages API can be modelled as a small state machine. With the beta advisor tool (type `advisor_20260301`, header `advisor-tool-2026-03-01`), the executor model consults an advisor model on the server, and one extra state variable matters: whether an advisor call is *pending*.

**Definition.** A call is pending if the assistant content has the advisor's `server_tool_use` block and no `advisor_tool_result` that answers it.

| Observed response | Cause | Next request |
| --- | --- | --- |
| Pending call, `stop_reason: "pause_turn"` | The turn paused before the advisor ran. | Append the assistant message unchanged, then resend with the same advisor tool and beta header. |
| Pending call, `stop_reason: "tool_use"` | The executor also called one of your client tools in that turn. | Return the `tool_result` blocks in the normal way. The advisor call executes when that request starts. |
| `pause_turn` on a request that enabled Resumable Messages (beta) | The turn paused. | Continue with the response's resumption token. |

**Invariant.** As long as the pending flag is set, `tools` includes the advisor definition. A resume request without it is rejected with a 400 `invalid_request_error`, because the waiting `server_tool_use` block has no tool definition to run against.

**Guard on the third row.** A continuation that enables Resumable Messages but carries no token can return a 400 error. The client should record, per request, whether the feature was enabled, and select the row accordingly. On that path `max_uses`, normally a per-turn cap on advisor calls, is applied to each request, so the turn can exceed it in total.